# Account reach and organization reach in a Claude Enterprise sign-out

A person's Claude account can belong to several organizations and can also carry an individual plan. When a Claude Enterprise administrator calls the Admin API endpoint `POST /v1/organizations/users/{user_id}/sign_out`, which is in beta, some effects follow the whole account and one stops at the organization that sent the request.

**Effects that follow the account.** Every sign-in session ends, on every browser and device. Every trusted device is ended as well. A trusted device is a browser, computer, or phone that the person registered as trusted for sensitive actions, and each one has to be registered again. Push-notification registrations also belong to the account. Because these three things are held at the account level, a sign-out from one organization is felt in the person's other organizations and on any individual plan.

**The effect that stops at the organization.** OAuth tokens are the only item limited in this way. The request ends the tokens issued for the calling organization and leaves tokens for other organizations valid. Ending those takes a separate request in each organization, sent with that organization's key. The person's `id` is identical everywhere, so the path stays the same. Tokens issued to the person's account, and not to any organization, keep working and are out of this request's reach.

**Things outside both boundaries.** API keys keep working, including Admin API keys that the person created. An Enterprise Admin API key stops when it is deleted in the **Keys** section of the API settings page in claude.ai (**API** under **Organization settings**), or on the API keys page of admin.claude.com if it isn't listed there. Anything already stored on a device remains on it, because the request deletes nothing locally.